# Review notes on a draft admin checklist for Claude Team and Enterprise plans

A colleague drafted a checklist for managing Claude accounts. Four lines need correction.

**Draft line 1: "To add a second team, split our existing Team plan in two."**
Change this. Additional teams come from purchasing additional Team plans. The line should send the reader to the team creation page, where a new Team plan starts with giving the team a name.

**Draft line 2: "If we want several Enterprise plans, use the same team creation page."**
The route for Enterprise is different. A customer who is interested in buying multiple Enterprise plans contacts Anthropic's Sales team.

**Draft line 3: "Everyone in the organization needs a business email address."**
The business email requirement applies to the account creator. For other members, public domains can be added to the organization's allowed email domains, including @hotmail.com, @yahoo.com and @gmail.com. Note that adding domains is an option for Owners of organizations that are not using domain capture. The checklist should also cover removal: an Owner opens the "Update organization email domains" modal and clicks the trash can icon shown to the right of the unwanted domain.

**Draft line 4: "Send name corrections to an Admin."**
Replace this with self-service steps, because one user's name cannot be changed by another user. The member logs in to their Claude account, navigates to Settings > General, edits "Full name" and clicks "Save changes."